# Managed-Agent Templates in Claude for Legal: An Overview

Anthropic's GitHub repository anthropics/claude-for-legal delivers each of its agents in two forms. The first is a Claude Code plugin, kept in the vertical directories at the root of the repository. The second is a Claude Managed Agent template, which a platform team deploys behind its own workflow engine. The templates live in `managed-agent-cookbooks`, and every directory there is a deploy manifest that points to the canonical system prompt and skills of the matching plugin. The plugin and the template therefore share one source of truth.

Five templates exist: `reg-monitor`, `renewal-watcher`, `diligence-grid`, `launch-radar` and `docket-watcher`. Each divides its job among leaf workers, the subagents that an orchestrator calls. Within a template, the final writer is the sole worker that holds the `Write` tool.

The repository calls these templates "cookbooks, not products." They are starting points that do not work out of the box and are not supposed to. A team adapts them to its document management system, contract repository, Slack workspace, notification routing and review cadence.

What a team receives is a working manifest structure, a reference architecture with security tiers, skills that the repository describes as proven in the Claude Code plugins, and examples of steering events, the instructions that direct a session. A production-ready agent is not included. The deploying team still has to wire the MCP connectors to its own systems, set the cadence, configure notification routing, tune the prompts for its practice, and run its own evaluation before trusting the output.

The cookbooks also state a firmer limit: the agents are no replacement for a lawyer. In the repository's words, "These agents monitor, extract, and draft. A lawyer reviews, verifies, decides."